"Hand the human a grep, not a mystery" is how Anthropic's On-Call Kit frames an unresolved investigation. Before anything is declared a mystery, the writer verifies and lists each thing that should make the system work; the template terms that step the signature move. Whatever remains unchecked is then named, together with the reason and the exact one-line command for the owner to run. In an investigation entry of the kit's `lessons.md` log, the verified list goes in the field "Checked out on paper" and the unchecked remainder goes in "Could not verify".